The Artifact-level `name` in the Claude Compliance API's `GET /v1/compliance/apps/code/artifacts` results is the Artifact's current title, or null if none is recorded. It can be a default title when nobody has named the Artifact, and it holds the title even when `versions` is empty, as for a Claude Doc or Claude Sheet. It may differ from the title of the version that `published_version_id` names, or from the first heading in a Doc's export. It never falls back to a version identifier, unlike `versions[].name`.